# Briefing: Self-serve HIPAA configuration for Claude organizations

**What changed.** Anthropic published a Claude changelog entry titled "HIPAA configuration is now self-serve." The change allows an eligible admin to get a Claude organization ready for HIPAA on their own. The entry's summary reads: "Eligible admins on Claude Enterprise and the Claude Platform can review the BAA and enable HIPAA settings in one flow." BAA stands for Business Associate Agreement, the agreement that the admin reviews and accepts during setup.

**Who it is meant for.** Anthropic names three kinds of organizations: healthcare providers, health plans, and data processors. According to Anthropic, these organizations can now get started without waiting on a separate process.

**Where it is offered.** Two products carry the self-serve flow. One is Claude Enterprise, and the other is the Claude Platform, which is the API offering. The changelog entry labels its account types accordingly, as Enterprise and API.

**The limit on coverage.** Having the flow in both products does not mean that the HIPAA configuration extends to everything in them. Anthropic states that not every feature is covered. It points customers to the lists in two places, the Help Center and the API docs, to check which features are included.